The DCF command in the financial-analysis plugin of Anthropic's anthropics/financial-services repository sets out to build an institutional-quality discounted cash flow (DCF) model, with comparable company analysis informing the valuation ranges. It lays out its workflow in five steps. Claude first gathers company information, then runs the comparable company analysis, builds the DCF model, cross-checks the valuation, and finally delivers the output.